A recruiting tool on Claude Sonnet 5 and Claude Opus 5 runs a background timer that pings the API while a recruiter reads résumés, so that stored context doesn't expire. The team wonders whether the timer earns its upkeep.

These pings are keep-alive requests, sent with `max_tokens: 1` to refresh the 5-minute prompt cache. On these two models, the 1-hour cache duration is the setting to use instead.

Anthropic's triage-job measurement shows why. On Claude Sonnet 5, keep-alives cost 7.7% less than the 1-hour setting with 5% of turns paused, and about the same with 10%. On Claude Opus 5, no difference was measurable at either share. With a pause of 6 minutes or more before every turn, keep-alives cost more on both models.

The team can remove the timer and switch both models to the 1-hour duration.